**The 60-second minimum on Snowflake queries**

Sixty seconds is the least Snowflake charges whenever a warehouse starts or resumes, including when the first query wakes a suspended one through auto-resume. Beyond that, running time is billed by the second until the warehouse auto-suspends after being idle. The minimum attaches to the start or resume, so further queries on a warehouse that is already up do not each pay it. For metadata queries and small scans, the snowflake-api skill in Anthropic's claude-tag-plugins repository prefers the `XSMALL` warehouse size.